Laboratory and clinical terms in a trial protocol can be shortened as follows: Alanine Aminotransferase (ALT), Aspartate Aminotransferase (AST), Absolute Neutrophil Count (ANC), Creatinine Clearance (CrCl), Left Ventricular Ejection Fraction (LVEF), Corrected QT Interval (QTc), Pharmacokinetics (PK) and Pharmacodynamics (PD). Data terms have short forms too, namely Case Report Form (CRF), Electronic Case Report Form (eCRF) and Electronic Data Capture (EDC). Claude finds each of these among the sample abbreviations for protocol Section 10.14 in the clinical-trial-protocol skill, published in Anthropic's anthropics/healthcare repository.